Hana leads a product design department and keeps hearing that her researchers get impressive things done with Claude. She can't say what those things are, what they cost, or how another team could repeat them.

Smart reports in Claude Enterprise address this. A smart report surfaces what a team gets done with Claude and what that work costs. According to Anthropic, the reports show ambitious work teams are doing with Claude and how Claude made it possible, and they then show how to turn that work into repeatable workflows so the rest of the organization can do it too. For Hana, a report on her researchers would pair the work with its spend and point to how other teams could adopt it. Anthropic announced smart reports as generally available for Claude Enterprise on October 28, 2026.